The new sandbox that follows a stop at the 1-hour limit in self-hosted Claude Managed Agents usually starts within about 2 minutes on Docker Compose and about 6 minutes on Kubernetes. It has the files in `/workspace`, the agent's working directory, including any that the interrupted tool call left behind. Files in `/tmp` are lost, and background commands from the old sandbox are not restarted.